**Installing Claude Code on Windows without curl's certificate revocation check**

If you'd rather sidestep curl's certificate revocation check than work around it, Windows offers two other ways to install Claude Code. One fetches files through .NET, which carries on when the revocation server can't be reached: open PowerShell and run `irm https://claude.ai/install.ps1 | iex`, the PowerShell installer. The other doesn't involve curl at all:

```powershell
winget install Anthropic.ClaudeCode
```